"Mapping Your Current AI Use" is the first exercise in Claude Academy's AI Capabilities and Limitations course. The learner lists 4–6 tasks that they actually used AI for in the last two weeks. Anyone who hasn't used AI much yet lists tasks they would like to use it for instead. The exercise is the foundation for every one that follows, and the learner keeps the list and returns to it in every lesson.